**Questions and answers: the ClinicalTrials.gov connector for Claude in drug development work**

*Do I need separate requests to find competing sponsors and to study their endpoints?*

No. With the ClinicalTrials.gov connector, which gives Claude access to the NIH/NLM registry of clinical studies, one prompt can cover both parts of a pipeline analysis. For instance: "What companies are developing drugs for Parkinson's disease? Analyze their trial endpoints". A pharmaceutical or biotech team doing competitive intelligence can thus ask at once which companies are working on the disease and which outcome measures, called endpoints, their trials use.

*Can Claude tell me the actual lab thresholds that earlier trials set for enrollment?*

The connector supports this when you are designing eligibility criteria, the inclusion and exclusion rules that decide who may join a trial. Name the condition, the phase and the lab value you care about, as in "What eligibility criteria do Phase 2 NASH trials typically use? Show me HbA1c cutoffs". The request asks for the typical criteria of prior studies and for the specific cutoffs among them. The connector's `search_by_eligibility` tool supports keyword searches in inclusion and exclusion text, such as "HbA1c > 8%", and `get_trial_details` returns the full criteria of a trial when given its NCT identifier.

*Is there anything beyond the connector for protocol work?*

Yes, Claude has a Clinical Trial Protocol skill. The Claude Academy tutorial "Using the ClinicalTrials.gov Connector in Claude" refers readers to a separate guide about it, titled "How to use the Clinical Trial Protocol skill with Claude".